**Q: When Claude Approvals mentions a classifier or Code Review in its status, should I hit rerun or leave it alone?**

It depends on the wording of the check's title. All of these titles mean that Claude Approvals needs an answer from Code Review or from a classifier, such as `repo/change_risk`.

Leave it alone for **Waiting for Code Review**, **Waiting for repo/change_risk** and **Waiting for classifiers**. With those three, you only wait for the result.

Rerun the **Claude Approvals** check for **A classifier had no result** and **A classifier has not run**. The same applies when a name takes the place of "A classifier", as in **repo/change_risk has not run**.